api-documenter is a subagent template for API documentation generation, listed in the claude-automation-recommender skill of Anthropic's claude-code-setup plugin. Like other subagents, it is a specialized Claude instance with its own context window and tools. It generates OpenAPI specs and endpoint documentation, using sonnet with Read, Write, Grep and Glob. The skill recommends it on detecting REST endpoints (Express routes, FastAPI paths), a GraphQL schema (`.graphql` files), an existing `openapi.yaml` or `swagger.json`, or routes without docs.